# Troubleshooting Get Cost By Dimension: paging and error responses

These entries cover the Claude API's beta cost endpoint, `GET /v1/organizations/analytics/cost`, known as Get Cost By Dimension.

**The report seems to be missing rows.**
Results arrive in pages. When the response has `has_more` set to true, its `next_page` field holds an opaque cursor, a value to send back as is. Repeat the request with that value in the `page` parameter and leave every other query parameter exactly as it was. You have reached the end when `has_more` is false, and `next_page` is then null.

**A later page returns HTTP 410.**
The cursor has expired. Cursors can lapse once the underlying data refreshes, which typically happens every 4 hours. The remedy is to restart pagination from the first page, which means sending the request without `page` and collecting the rows afresh.

**The request returns HTTP 400.**
Read `error.details.error_code` in the response body. The code that this endpoint lists there is `cmek_key_disabled`, which comes with status 400. A 400 is also what organizations with HIPAA readiness enabled receive, since the endpoint is not available to them, and what a parent organization receives when it has child organizations and all of them have HIPAA readiness enabled.

**Some other error status comes back.**
Like any method, this one can return the Claude API's general HTTP errors as well, so a client should not assume that 400 and 410 are the only failures. Compare your request with Anthropic's examples, which send these two headers whether they target the Claude API, Claude Platform on AWS or Google Cloud (Anthropic managed):

```
anthropic-version: 2026-10-21
anthropic-beta: analytics-usage-cost-2026-08-24
```

On the Claude API, also confirm that the key has the `read:analytics` scope or is an Admin API key.